Rafael drafted a specification for a new Model Context Protocol (MCP) capability on his own. It is full of phrases such as "servers will probably want to" and "it's best if clients", and no one is named as responsible for it. A reviewer tells him it isn't ready.

MCP extensions have requirements for both wording and ownership. The specification needs to use RFC 2119 language: MUST, SHOULD and MAY. Rafael should rewrite his loose phrases with those keywords.

The extension must also have an associated working group or interest group, and at least one Extension Maintainer listed in the repository's `MAINTAINERS.md`. That role matters in practice, because Extension Maintainers approve changes to the extension. Only a stage change, such as moving from Experimental to Beta, goes to a Core Maintainer for approval.